**Q: Several of us publish updates to the same plugin. Does the API say who uploaded a version?**

Yes, when the uploader was recorded. The version object that Create Plugin Version (`POST /v1/organizations/plugins/{plugin_id}/versions`) returns in the Claude Enterprise Plugins API has a `created_by` field for this. In an example response it reads:

```json
"created_by": {
  "email_address": "user@example.com",
  "type": "user_actor",
  "user_id": "user_01WxYzAbCdEfGhJkMnPqRsTu"
}
```

The person in that example is identified by `email_address` and by a `user_id` beginning with `user_`, with `type` set to `user_actor`. Check for null before reading those subfields, because `created_by` is null when the uploader was not recorded.